Most chats with a wedding-planning assistant never touch a website, so its developer wants the web-browsing definitions found through tool search instead of loaded up front. Their first draft marks only the clicking actions for late loading.

With the browser use tool (`browser_toolset_20260801` on the Messages API, paired with `claude-opus-5-6`), deferral can't be partial. The `defer_loading` field in `configs` defaults to `false`, controls whether the toolset's definition is deferred for tool search, and must resolve to the same value on every enabled member tool. With the four optional members (`javascript_exec`, `file_upload`, `read_console`, `read_network`) left disabled, it goes on the other 27. In Python:

```python
members = [
    "navigate", "screenshot", "zoom",
    "left_click", "right_click", "middle_click", "double_click",
    "triple_click", "hover", "left_click_drag", "left_mouse_down",
    "left_mouse_up", "mouse_move", "scroll", "scroll_to",
    "type", "key", "hold_key", "wait",
    "read_page", "find", "get_page_text", "form_input",
    "new_tab", "list_tabs", "switch_tab", "close_tab",
]
toolset = {
    "type": "browser_toolset_20260801",
    "configs": {name: {"defer_loading": True} for name in members},
}
```

Any optional member enabled later needs the same value.